`AADSTS70043` and `AADSTS53003` are Microsoft Entra error codes that Claude's Microsoft 365 connector can return. `AADSTS70043` indicates a Conditional Access sign-in frequency policy. `AADSTS53003` indicates a policy set to block access, and the Conditional Access tab of the failed sign-in entry says which one. If the blocking policy is a sign-in frequency or location-based one, Anthropic recommends excluding its IP ranges from that policy. Doing so lifts the policy for all connector activity of every member, and it isn't meant for device compliance policies.